Players of a text adventure game stare at a blank screen while Claude composes the next scene. The developer wants words to show up as they are produced. The game calls Claude over raw HTTP through a Google Cloud project.

Streaming solves this, and the way to turn it on depends on which of the two Google Cloud offerings the game uses.

On Claude Models on Google Cloud (Anthropic managed), where Anthropic operates the Claude API, streaming is a field. The developer adds this to the request body:

```json
"stream": true
```

On Claude Models on Google Cloud (Google managed), where Google operates Claude models in Agent Platform, streaming has a separate endpoint. The developer sends the request to a URL ending in `:streamRawPredict` instead of one ending in `:rawPredict`. So one offering needs a body change, and the other needs a different endpoint.